BlueFlame AI, a financial services company that builds analysis tools for lean investment teams on the Claude Platform, reduced document analysis time from more than 4 hours to minutes by using Claude. The figure comes from Anthropic's customer case study of BlueFlame, which presents it among the company's results and summarizes it under the heading "Minutes not hours."